The `settings.json` page in Claude Desktop's Settings gained a list of saved SSH connections in v18.35363.2 (2026-12-04), as one of that release's Code changes. The list let you view a host's Claude Code settings. It wasn't available in three cases: in third-party deployments, where `allowedWorkspaceFolders` is set, or where a HIPAA restriction applies.